Leila runs engineering at a mid-sized retailer and has four agents to set up: a live ticket router, an everyday coding helper, a long-running analyst and a large cross-system overhaul. Each one needs a `model` value when it is created through Create Agent (`POST /v1/agents`), the beta Managed Agents endpoint of the Claude API.

The model descriptions map onto her jobs. `claude-haiku-5-5` is the fastest model for high-volume, real-time tasks, which suits ticket routing. `claude-sonnet-5-6` is an efficient model for coding and agents, so it takes the coding helper. `claude-opus-5-6` offers powerful intelligence for coding, knowledge work and long-running agents, matching the analyst. For the overhaul she picks `claude-fable-5-2`, built for the most ambitious work in coding, enterprise workflows and the sciences.

```json
{"name": "ticket-router", "model": "claude-haiku-5-5"}
```

Each request carries `managed-agents-2026-04-01` in the `anthropic-beta` header.